A coding assistant is a typical promptable offering on Claude Platform, which sorts products built on Claude into promptable and non-promptable according to what end customers can do. In a coding assistant, end customers describe any feature, fix, or script they want. What they get back is code and explanations. The example covers the typical form of the product, and a coding tool that works differently is classified by its own customers' abilities.